**Cost of toggling web fetch**

*Web fetch enabled only when a user pastes a URL. What do I lose from the Claude API prompt cache?*

Two of the three levels. Switching the web fetch tool on or off between requests invalidates the system cache and the messages cache. In the `tools` → `system` → `messages` prefix order, that is everything from the system level onward.

The direction doesn't matter. Enabling web fetch for the turn with the URL triggers the invalidation, and disabling it on the following request triggers it again. If you depend on a cached system prompt and conversation history, hold the web fetch setting constant across those requests. Web search behaves the same way when you enable or disable it.